The MagicSchool Connector, found on the Claude marketplace as MagicSchool AI, imports classroom-ready materials into an educator's MagicSchool Resource Library when the educator's organization has enabled it. Its listing gives lesson plans, activities, planning notes and reusable instructional resources as examples of what can be imported. After the import, the educator can access those materials and edit them later in MagicSchool.